**Reviewing a PR for our own transparency log verifier ahead of Anthropic's ML-DSA-65 rollout. What has to be in it, and by when?**

Look for two behaviors, both due before February 5, 2027, the date from which Access Transparency checkpoints carry an ML-DSA-65 signature next to the ECDSA one.

1. The checkpoint parser accepts more than one signature line.
2. The key loader reads each key's `algorithm` first and skips unsupported ones before it parses that key's `verifier_key`.

Order matters in the second item. `verifier_key` is the key written as a note-verifier string, and its type identifier differs between `ecdsa_p256_sha256` and `ml_dsa_65`, so the skip has to come ahead of the parse. Both requirements apply to any custom verifier of this beta Compliance API log, including one that handles only ECDSA.